**Reading a teammate's Java code for Claude Managed Agents, I keep seeing `BetaManagedAgentsFileResourceParams`. Does that class upload something? What are its two builder methods for?**

It uploads nothing. In the Anthropic Java SDK, `BetaManagedAgentsFileResourceParams` describes a file resource for a Managed Agents session, meaning a file that was already uploaded and is to be attached to the session. Import it from `com.anthropic.models.beta.sessions`.

The `.fileId(...)` method identifies the uploaded file by the ID that `client.beta().files().upload(...)` returned. The `.mountPath(...)` method sets the path where that file is mounted, for instance `"/data.csv"`.

```java
import com.anthropic.models.beta.sessions.BetaManagedAgentsFileResourceParams;

var fileResource = BetaManagedAgentsFileResourceParams.builder()
    .fileId(file.id())
    .mountPath("/data.csv")
    .build();
```

You pass the built object to `addResource(...)` on the `SessionCreateParams` builder when calling the beta method `client.beta().sessions().create(...)`.